**Looping over beta messages in Python without a pyright report**

A loop that prints the content of each beta Claude message draws a pyright report in Python SDK v2, because a system message may have no `content`. Ruling out that role first clears it:

```python
if message["role"] != "system":
    print(message["content"])
```

Calling `message.get("content")` is the alternative. Type checking also disallows `clear_at` and `output_config` on user and assistant messages, as they belong to `BetaSystemMessageParam`. Both rules concern `BetaMessageParam` alone.